Jonas adds a "try another answer" button to his chat app. It sends a new question from an earlier point in the conversation, and each press returns HTTP 400.

His app uses Threads in the Claude API's Messages API (`POST /v1/messages`), where a request names the response it continues in `previous_message_id`. Each response can be continued only once. When `previous_message_id` names a response that has already been continued, `error.details.error_code` is `thread_already_continued`.

Jonas's button points to a response that already has a follow-up, so it cannot branch from there. To carry on, the request must continue from the Thread's most recent response `id`. His app should update the stored `id` after every completed turn and use that value for the next request.